An online shoe store has three support queues, and its routing code matches queue names exactly. The developer's first prompt left the choice of label open, so nothing ruled out an unknown label or two labels on a message that mentions both a late parcel and a wrong size.

A ticket routing prompt for the Claude API spells out the valid intent categories, meaning the labels a ticket may receive, inside `<intents>` tags. It also states that only one applies:

```
The valid intents are:
<intents>
<intent>Support, Feedback, Complaint</intent>
<intent>Order Tracking</intent>
<intent>Refund/Exchange</intent>
</intents>

A request may have ONLY ONE applicable intent. Only include the intent that is most applicable to the request.
```

This list holds three categories: `Support, Feedback, Complaint`, `Order Tracking` and `Refund/Exchange`. For the mixed message, the prompt directs Claude to choose whichever single intent is most applicable.